**Q: What do I actually get back at the end? My team needs something for a pitch book as well as the model.**

Both come out of the merger-model skill in Anthropic's anthropics/financial-services repository. The first deliverable is an Excel workbook with six parts: an assumptions tab, sources and uses, a pro forma income statement, an accretion/dilution summary (whether the deal raises or lowers earnings per share), sensitivity tables and a breakeven analysis. The second is a one-page merger consequences summary intended for a pitch book. These outputs make up Step 7, the last step of the skill's workflow in the investment-banking plugin.